**Q: When I rewind files with the Claude Agent SDK for TypeScript, I assume every path gets put back. Is that right, or can some be left alone?**

Some can be left alone. The rewind has safety guards that may refuse to restore or delete a path. Version 0.3.216 of the TypeScript SDK added a `skippedLinks` count to `rewindFiles` responses, giving the number of paths that those guards refused to restore or delete. The field is optional, so your code has to handle responses that do not include it. It is a count, which tells you how many paths were skipped, and it is worth checking before you tell a user that the rewind touched everything.